**Q: Finance flagged our Claude spend export as a hundred times too high. We read the amounts from `/v1/organizations/cost_report` as dollars, since it says USD. Is that wrong?**

The currency is USD, but the unit is the cent. This endpoint, the Cost API half of the legacy Usage and Cost API for Claude Console organizations, reports every cost as a decimal string in the lowest currency unit. A value of `"2500"` therefore means $25.00, so parse the string as a decimal and divide by 100.

The report gives service-level breakdowns covering token usage, web search and code execution, but it excludes Priority Tier costs. Its only bucket width is one day (`1d`). New integrations should use the Usage and Cost Analytics API, which is in beta.